The mabl MCP server, a Claude marketplace plugin for end-to-end tests, lists eight tools whose names start with create_mabl_:

```
create_mabl_application
create_mabl_branch
create_mabl_credentials
create_mabl_data_table
create_mabl_environment
create_mabl_flow
create_mabl_plan
create_mabl_test
```

Each name ends with the kind of object it refers to: an application, a branch, credentials, a data table, an environment, a flow, a plan or a test.